A data engineer faces a project too large for one agent to finish step by step. He wonders whether a lead agent could start helpers and hand each one a piece, so that the parts are done side by side.

Claude Managed Agents has a feature for this called multi-agent coordination. It lets agents spin up and direct other agents in order to parallelize complex work. There was a condition attached at launch: Anthropic's announcement of April 8, 2026 listed multi-agent coordination as available in research preview, with access by request. Managed Agents as a whole launched in public beta on the Claude Platform that day, but under those terms the engineer would have had to request access to this particular feature.